Three tickets land on the developer of a podcast-research agent that runs on Claude Opus 4.6 with adaptive thinking. Reasoning summaries clutter the stored responses, one reply ran far too long, and the producer wants a rough target for an entire multi-step research run.

Each ticket maps to a different Claude API control:

- **No thinking text:** set `thinking.display` to `"omitted"`. Claude Opus 4.6 defaults to `"summarized"`. The change empties the thinking blocks but leaves generation and billing as they were.
- **A hard limit on output:** set `max_tokens`. It counts thinking and text together, and in a tool loop it applies to each request separately.
- **A target for the whole agent loop:** set a task budget.

```json
{
  "max_tokens": 8000,
  "thinking": {"type": "adaptive", "display": "omitted"}
}
```